A robotics researcher named Hana maintains a codebase built on tools that few web developers have heard of. She is about to ask Claude Code "recommend automations for this project", and she worries that the suggestions can only come from a fixed list aimed at React apps and database migrations.

Her request goes to the claude-automation-recommender skill in the claude-code-setup plugin. Its skills reference file does list examples of skills, meaning packaged workflows, reference materials and best practices, but it presents the list as a set of common patterns. The note reads: "These are common patterns. Use web search to find skill ideas specific to the codebase's tools and frameworks."

The instruction to Claude, then, is to go beyond the listed examples and search the web for skill ideas that fit the tools and frameworks Hana's codebase uses.